Tomás wrote a server for a video studio that tells a connected AI application whenever something happens on its side. After each announcement, his code waits for the client to confirm receipt. No confirmation arrives, and he assumes the client is broken.

The waiting is the mistake. In the Model Context Protocol (MCP), announcements of this sort are notification messages: one-way messages that inform about events and do not require a response. A Progress Notification about a long-running operation or a Logging Message Notification carrying a system log message is sent, and the sender is owed nothing in return. Tomás should remove the wait after sending notifications. Expecting an answer is appropriate only for MCP's other main category, request-result messages, where a request such as Call Tool Request is paired with a result.